**I've been writing Rust for years and I'm used to my IDE jumping to definitions and flagging errors as I go. Does the Rust plugin for Claude Code give me anything like that?**

Yes. The Rust Analyzer LSP plugin for Claude Code is described in its marketplace listing as delivering IDE-quality features. The listing names four of them:

- Go-to-definition, which locates where a function, struct or other item is defined.
- Find-all-references, which lists the places where an item is used.
- Intelligent code completion.
- Real-time diagnostics from rustc, the Rust compiler, and from clippy, the Rust linter.

Because diagnostics come from both rustc and clippy, the plugin surfaces compiler feedback as well as lint warnings.